A developer runs a live shopping chat on the Claude API with Claude Haiku 5.5 and has to decide what happens when the app accidentally alters an earlier message: should the shopper see a failure, or a reply made with less context?

Claude Haiku 5.5 has preserved thinking, which checks every replayed `thinking` block against the system prompt, tools and messages that came before it. The `prefix_mismatch_behavior` setting controls the outcome of a mismatch. With `"error"`, the request fails loudly, which fits when a mismatch can only mean a bug. With `"drop_block"`, the reasoning after the edit point is lost but the request is still served, which makes it a workable stopgap. A shop that still has a known, unfixed edit should use `"drop_block"` in production, because `"error"` must not run there while such a cause remains.